A pottery-supply shop's developer prefers a plain secret key to logging in through a browser. She is trying Claude Managed Agents (beta) for an autonomous stock-description writer and wants both her Python code and the command-line examples to find that key.

The API key route on the Claude API has two steps. She creates a key, then sets it as an environment variable:

```bash
export ANTHROPIC_API_KEY="sk-ant-..."
```

The Claude SDK and the `ant` CLI both read `ANTHROPIC_API_KEY` automatically, so her Python client takes no key argument:

```python
from anthropic import Anthropic

client = Anthropic()
```

Two limits apply. The export lasts only for the current shell session, so a new shell will not have it. Setting the key also does not provide the `ant` program; she still has to install the CLI before running CLI examples.